Logging a removed installation setting means logging a pair of values, since the Claude Enterprise Plugins API gives the result no `id`. For a group's setting on an organization-owned plugin, the response looks like this:

```json
{
  "type": "plugin_installation_setting_deleted",
  "plugin_id": "plugin_01Hq3vX8kZcN2mB7pR4tY9wL",
  "target": { "type": "rbac_group", "rbac_group_id": "rbac_group_01F3xQqQzXyWvUtSrQpOnMlK" }
}
```

Removing the organization-wide setting would put `{"type": "organization"}` in `target`. The Python SDK call that produces the response above, using a `write:plugins` key, is:

```python
client = anthropic.Anthropic()

client.organization.plugins.installation_settings.remove(
    "rbac_group_01F3xQqQzXyWvUtSrQpOnMlK",
    plugin_id="plugin_01Hq3vX8kZcN2mB7pR4tY9wL",
)
```